**Semantic search on MongoDB: does the MongoDB (Self-Managed MCP) plugin for Claude cover it?**

Yes, through its `mongodb-search-and-ai` skill. The Claude marketplace listing says this skill guides MongoDB users through implementing and optimizing three kinds of search solution. Atlas Search is the full-text option, Vector Search is the semantic option, and Hybrid Search is the third. Vector Search is the one that matches your question. The description says to use the skill when users need to build search functionality. It is one of seven skills included in the MongoDB (Self-Managed MCP) plugin, and its guidance extends to optimization as well as implementation.